The native Zoom SDKs are written in C++, according to "SDK Wrappers and GUI Integration", a guide in the partner-built Zoom plugin of Anthropic's knowledge-work-plugins repository. The guide draws a direct consequence from this: code in another language, or an application built on a GUI framework, has to reach the SDK through a wrapper or through direct integration.